**What does a grow-pipeline run actually look like when it's done, by default?**

By default, the grow-pipeline skill in Anthropic's small-business plugin delivers a visual artifact, which is an HTML page in the house style. Stat tiles show the counts of prospects found, drafted and sent. The prospect list appears as rows, each with its reason for contact, and an inferred-contact pill (a small label) marks any row whose contact was inferred rather than verified. Every drafted message is presented as a copy block, so the owner can copy the text and send it by hand.